**I keep hearing about Y Combinator in stories on Claude Code startups. Am I right that it's an accelerator that has launched thousands of companies?**

Yes. Anthropic's article "How three YC startups built their companies with Claude Code," dated November 17, 2025, described Y Combinator as a startup accelerator that had launched over 5,000 companies since 2005. It put the combined valuation of those companies at over $800B and named Airbnb, Stripe and DoorDash among them. Those figures are the ones the article gave at publication, as background for its profiles of HumanLayer, Ambral and Vulcan Technologies.